**Reading every version of a skill across pages**

To collect a skill's complete set of versions from the Claude API, a client repeats the beta List Skill Versions request until the results run out. After each response it looks at the token for the following page. If that token is `null`, the listing is finished. Otherwise the client copies it into the next request. The token comes from the response field `next_page`, and it goes back in through the optional query parameter `page`.